**The `/receipts` command and its arguments**

`/receipts` is the command of the Receipts plugin for Claude Code, which generates a personal impact report from session transcripts. Run with no argument, it covers the last 30 days. The word `week` narrows the window to 7 days, `quarter` widens it to 90, and a number sets that many days. The form `/receipts for <project>` scopes the report to one project.

```
/receipts            # last 30 days (default)
/receipts week       # last 7 days
/receipts quarter    # last 90 days
/receipts 14         # last 14 days
/receipts for myrepo # scope to one project
```